A rejected request in an application that gives Claude computer use or browser use can trace back to a single property. If `strict: true` appears on `browser_toolset_20260801` or on `computer_toolset_20260801`, the Claude API refuses the request, because neither toolset entry accepts that setting. The property switches on strict tool use, which enforces JSON Schema compliance on tool inputs, and these two entries are excluded from it.